**Why Claude never reacted to the failing tests**

Lena, a QA engineer, launched her tests with `claude --bg --exec 'pytest -x'` and saw a failure go by. She expected one of her running Claude Code sessions to notice it and respond, and none did.

That is how a background shell job works. Whether it is started with `--exec` or by typing `!` first in the agent view dispatch input, the job runs the command in place of Claude. No model is invoked, and the output is not sent to any session.

The command runs as a PTY-backed job and gets its own row in agent view, the research-preview screen opened with `claude agents`. The row's status is the most recent line of output, so Lena can follow progress at a glance. When she wants Claude to investigate the failure, she dispatches a Claude session with a prompt instead.